Before putting a Zoom meeting processor on a long-running server, operations lead Gustavo asks what it cleans up when a stream ends and what it does if the control connection drops.

The processor follows the manual RTMS WebSocket example in the Zoom plugin for Claude (`anthropics/knowledge-work-plugins`). On an RTMS stopped webhook event, `handleRTMSStopped` takes the `rtms_stream_id`, closes both the signaling (control) and media (data) WebSockets, and deletes the stream from its connection and session maps:

```javascript
if (signalingWs) signalingWs.close();
if (mediaWs) mediaWs.close();

signalingConnections.delete(streamId);
mediaConnections.delete(streamId);
activeSessions.delete(streamId);
```

A dropped signaling socket is handled differently. The example's `close` handler logs the code and reason, removes the connection from `signalingConnections`, and carries only the comment "Implement reconnection logic if needed". It does not reconnect, so Gustavo's team has to write that logic if they want it.